**Q: `scope` and `source` in a spend limit increase request's summary: what do they look like?**

In Anthropic's example response for the Claude API's beta Get Spend Limit Increase Request endpoint, both sit inside `spend_summary`, and each is a small object with a `type` of `"user"` and a `user_id`:

```json
{
  "scope": {
    "type": "user",
    "user_id": "user_01WxYzAbCdEfGhJkMnPqRsTu"
  },
  "source": {
    "type": "user",
    "user_id": "user_01WxYzAbCdEfGhJkMnPqRsTu"
  }
}
```

Their shape differs from the `actor` object in the same summary. That one uses the type `"user_actor"` and adds `name`, `email_address` and `deleted`, whereas the example's `scope` and `source` carry only the two fields above.